**Claude Code self-hosted runner refuses sessions after a config copy was edited**

*I found a copy of our host config under the runner's base directory and tweaked a file there, figuring new sessions would pick it up. Now sessions fail. What happened?*

You modified the verified snapshot. With `--host-config-snapshot disk`, the default mode, the self-hosted runner copies its startup snapshot of the host config directory into a runner-owned directory under `--base-dir`. Each time a session starts, it checks every file in that copy against a digest held in memory. When a file has been modified, the session fails and the runner refuses sessions until you restart it, so a restart is the way out.

The flag requires Claude Code v2.1.271 or later. Self-hosted environments, which run Claude Code cloud sessions on your hosts, are in public beta on Team and Enterprise plans.